Someone who keeps a business account on Bling and wants to reach and manage it from inside Claude can use a plugin offered in the Claude marketplace. That plugin is Bling MCP. By its own listing's description, it is the official connector for Bling built on the Model Context Protocol (MCP). The claim that Bling is Brazil's leading e-commerce platform also comes from that listing.